# Review comments on a team runbook for Claude Code scheduling

The draft runbook proposes these lines, all using `/loop`, the Claude Code bundled skill that repeats a prompt inside an open session:

```text
/loop 20m /review-pr 1234
/loop 30m /verify
/loop 1h /mcp__github__list_prs
/loop 1d summarize yesterday's merged PRs
```

**Line 1: approved, with a condition.** A skill can serve as the loop's prompt and is re-run each iteration. It executes only if Claude is allowed to invoke it on its own, so confirm that `/review-pr` is not withheld by a `skillOverrides` setting or a `Skill` deny rule.

**Line 2: will not run.** The bundled `/verify` skill is marked `disable-model-invocation: true`. When the schedule fires, Claude receives it as plain text.

**Line 3: same outcome.** MCP prompts are delivered as plain text on a scheduled fire, as are built-in commands like `/clear`, `/model`, and `/permissions`.

**Line 4: wrong tool.** The runbook says this report should arrive daily even when laptops are off. Loop tasks are session-scoped. `--resume` or `--continue` restores unexpired ones, with exceptions, but that is not independent scheduling. The session-independent options are a cloud scheduled task, a Desktop scheduled task, and GitHub Actions.

A cloud task fits this report. It needs no running machine and no open session, persists across restarts, and runs on Anthropic-managed cloud by default. Its 1-hour minimum interval is no obstacle for a daily job. Before moving it, note that it works from a fresh clone without local files, uses MCP connectors configured per task, and handles permission prompts in Auto mode by default.